A finance dashboard does not have to look like a default spreadsheet. The look can be described in words, covering color, spacing and type: muted sage green as the accent, plenty of whitespace, restrained typography, all under a label such as "quiet luxury" or editorial. That description goes directly into the prompt that asks Claude to create the spreadsheet dashboard. Open the finished file after downloading it to judge the design, as formatting does not appear in the preview in chat.